# Pairing session: pointing a connector's token exchange at an MCP tunnel

Dana runs the tunnel stack. Ravi is new to MCP tunnels in Claude Enterprise.

**Ravi:** I can't find **Tunnels** in **Organization settings** on claude.ai.

**Dana:** That page is for Owners in an Enterprise plan organization, provided no compliance configuration rules out tunnels. You aren't an Owner, so we'll use my session. If I met those conditions and still couldn't see it, I'd ask our Anthropic account team for access to MCP tunnels.

**Ravi:** You're in the Tunnel OAuth configuration now, where the OAuth endpoints are set. Why did **Token endpoint** refuse our internal hostname?

**Dana:** The field takes two kinds of URL: one under `tunnel.anthropic.com`, or one on the origin of **Authorization endpoint**. Ours was neither.

**Ravi:** Claude saves OAuth metadata. Will the saved copy hide this edit?

**Dana:** No. The issuer and endpoints in a Tunnel OAuth configuration aren't affected by that copy. My correction to `resource` in the metadata itself is different.

**Ravi:** Can we flush it?

**Dana:** We can't clear it. The change applies when Claude reads the metadata again at a sign-in. With a Tunnel OAuth configuration, and also with the split metadata method, Claude saves the MCP server's metadata and the authorization server's metadata together.

**Ravi:** How long do we wait?

**Dana:** If both reads succeed, a sign-in refreshes both once the copy is more than 5 minutes old. If either read fails, Claude can stay on the saved copy for up to 24 hours, and a correction to either document waits that long.